**Self-test: availability, data retention and responses for Claude PDF support**

Answer each question before reading the explanation.

**1. True or false: only the largest Claude models accept PDFs.**
False. PDF processing is supported by all active Claude models, and the feature is stable.

**2. A team calls Claude through Amazon Bedrock and wants to pass a PDF's URL. Will that work?**
No. PDF support is stable on Amazon Bedrock and on Amazon Bedrock (bedrock-runtime), but both take base64 sources only, meaning the PDF is encoded and placed in the request.

**3. Do the two Google Cloud offerings behave alike?**
They differ. Claude Models on Google Cloud (Google managed) is limited to base64 sources. Claude Models on Google Cloud (Anthropic managed) is stable without that note, as are the Claude API and Claude Platform on AWS.

**4. Complete the sentence: "PDF support is eligible for zero data retention (ZDR), but ..."**
"... restrictions apply to Covered Models." Stating the eligibility without this exception is incomplete.

**5. Where in a Messages API response is Claude's answer about the PDF?**
It is in `content`, as text blocks of this shape:

```json
{
  "type": "text",
  "text": "This document is an addendum to the Claude 3 model card, reporting updated evaluation results. The key findings include..."
}
```

**6. Which field shows how many tokens the request consumed?**
The `usage` object reports it, with `input_tokens` and `output_tokens`:

```json
"usage": {
  "input_tokens": 45000,
  "output_tokens": 300
}
```